**Scoring how early the first correct chunk appears (Claude Cookbook RAG guide)**

A query whose first correct link sits at position 1 scores 1, one whose first correct link is at position 2 scores 0.5, and one with no correct link scores 0. Correct links further down the list change nothing, because only the earliest match counts. This per-query reciprocal rank feeds the Mean Reciprocal Rank metric in the Claude Cookbook guide on retrieval augmented generation (RAG). The Python function that computes it is `calculate_mrr(retrieved_links: list[str], correct_links: set[str]) -> float`, built around this loop:

```python
for i, link in enumerate(retrieved_links, 1):
    if link in correct_links:
        return 1 / i
return 0
```